A property-management tool shows a chronological log of the maintenance requests its agent has handled. The log keeps arriving with the latest request on top, so the developer fetches every page and reverses the list in memory.

The API can sort it. In Claude Managed Agents (beta), where each request here is one session, `GET /v1/sessions` takes an `order` query parameter that sets the sort direction by creation time. It accepts `asc` or `desc`. The default is `desc`, newest first, which explains what the developer sees when the parameter is left out.

For oldest first, the request is:

```
GET /v1/sessions?order=asc
```

Keep the same `order` while paging. The `page` cursor returned with results encodes the order of the request that produced it, and reusing it with a different `order` returns a 400 error.